The README of the feature-dev plugin, Anthropic's 7-phase feature workflow for Claude Code, includes tips for users. It says to be specific in the feature request, since more detail means fewer clarifying questions. It says to review agent outputs, which provide insights about the codebase. It also says not to skip phases, because each phase builds on the previous one and serves a purpose.